A release manager at a logistics company keeps a change log of every component that lands on a server. Before approving a ticket that installs the self-hosted Agent Proxy (public beta) on a Linux VM, he asks which version the team will get and what will appear on screen.

The version is decided by Claude Code. The `claude self-hosted-agent-proxy download` command downloads the Agent Proxy version pinned by the Claude Code installation that runs the command. On this VM, that is the `claude` belonging to the proxy's account:

```bash
sudo -u agent-proxy -H /var/lib/agent-proxy/.local/bin/claude self-hosted-agent-proxy download --key-file /etc/agent-proxy/agent-proxy-key
```

The output comes in a fixed order. The license and beta notices are printed first, and the download of the pinned version follows.